**Claude Platform on AWS, customer-managed key attached to a workspace, no EFS. Access Transparency on or off?**

On, for that workspace. Claude Platform on AWS has two triggers for Access Transparency, the feature that records when someone at Anthropic views your data: turning on Enterprise Frontier Safeguards (EFS) for a workspace, or attaching a customer-managed key to it. Either one is enough, so your key did it without EFS.

No separate step is needed, because activation is automatic, and you can't turn it off afterward. It also applies to one workspace at a time, so the trigger affects only the workspace where you attached the key.